`report-generation-prompt.md` is the prompt template that Anthropic's `anthropics/claude-code-monitoring-guide` repository on GitHub points users to when they want a Claude Code productivity report of their own. The repository's sample report, `sample-report-output.md`, was generated by Claude Code from telemetry metrics and the Linear MCP integration, and its opening note reads: "To generate your own report, use the prompt template in report-generation-prompt.md."